Leftover credentials need attention in the last step of moving an MCP tunnel install in Claude Enterprise onto a certificate authority (CA) that setup added. Say you got two setup tokens for the install and one was revoked earlier: an Owner revokes the remaining one. On Helm, the Kubernetes Secret that stored the token also goes, so delete any Secret named `tunnel-setup`. Docker Compose has no such Secret, since setup prompts for the token there. The Owner does the revoking in claude.ai, on the tunnel's page, under **Setup tokens**.